**Worked Example: One Request Through Vanguard Advisor Tools**

Suppose an advisor has added the Vanguard Advisor Tools connector to Claude and needs to solve for a target portfolio. The advisor asks Claude to look at Vanguard's model portfolios and set out their details side by side. What the connector can contribute follows from its marketplace listing.

**The tool involved.** Only one tool is listed for this connector, `get_model_portfolios`, so that is the listed tool available for the request.

**The data that comes back.** For a need of this kind, the connector returns detailed data on model portfolios. Expense ratios are part of it, along with asset class, start date and portfolio characteristics. The advisor could use those details as the headings of the side-by-side comparison.

**The boundary on that data.** Everything returned is publicly available US model data, because the connector exposes nothing else. Access is read-only. If the advisor followed up by asking the connector for a client's account details, it would have none to give: client, account and personally identifiable information (PII) is neither accessed, returned nor stored by the connector.

**The status of the result.** The comparison is reference material. The Vanguard Advisor Tools listing states that third-party tools are offered for informational purposes only and that they do not constitute investment advice.